`scratch-workspaces/`, in the application-data directory of Claude Desktop on third-party (3P), holds the private working folders of Code sessions that users start without choosing a folder. After a user deletes such a session, the app removes its folder and files about a week later. Automatic deletion of idle sessions removes the folder along with the session. A folder that another session still uses stays. One that a scheduled task runs in also stays, unless automatic deletion deletes the session. With `codeSessionRetentionDays` set, that folder stays only while the task's creation or last run falls within that period.